**Building a gardening helper on macOS. I'd like Claude to stick to a handful of horticulture sites and not search endlessly. Possible?**

Both limits are available. In Claude for Foundation Models, the beta Swift package for Apple's Foundation Models framework (macOS 27 and the other OS 27 betas), the `.webSearch` and `.webFetch` server tools each accept two optional arguments.

`domains` filters sites and takes one of two forms. `.allowing([...])` lists the domains to permit, which fits your horticulture list. `.blocking([...])` lists the domains to exclude. `maxUses` caps how many times the tool is used. You can set either argument, both or neither. The tools go in `serverTools:` on the model, here with only the cap:

```swift
let model = ClaudeLanguageModel(
  name: .sonnet5,
  auth: auth,
  serverTools: [.webSearch(maxUses: 5)]
)
```